**Which IAM permissions cover telemetry destinations on Claude Platform on AWS?**

I'm writing a policy and need the action name for each telemetry destination call.

On Claude Platform on AWS, these actions use the `aws-external-anthropic` prefix. Seven of them manage the destinations themselves. The routes below are relative to `/v1/organizations/telemetry_destinations`:

| Action | Route |
| --- | --- |
| `CreateAccountTelemetryDestination` | `POST` on the collection |
| `ListAccountTelemetryDestinations` | `GET` on the collection |
| `GetAccountTelemetryDestination` | `GET /{id}` |
| `UpdateAccountTelemetryDestination` | `POST /{id}` |
| `DeleteAccountTelemetryDestination` | `DELETE /{id}` |
| `TestAccountTelemetryDestination` | `POST /{id}/test` |
| `ListAccountTelemetryDestinationWorkspaces` | `GET /{id}/workspaces` |

An update is a `POST` to the destination's ID. Adding or removing a single workspace is authorized by two further actions, `AddTelemetryDestinationWorkspace` and `RemoveTelemetryDestinationWorkspace`.